`OpenTelemetry = false` and `ANTHROPIC_OPEN_TELEMETRY=false` were the two switches that disabled OpenTelemetry tracing as of `Anthropic.Foundry` 0.8.0 (2026-10-14), the Foundry package of the Anthropic C# SDK. The first was set when initializing the client in C#:

```csharp
OpenTelemetry = false
```

The second was an environment variable:

```
ANTHROPIC_OPEN_TELEMETRY=false
```

Either one turned off the native tracing that this version introduced.